**Q: I've run operations teams for years, and tiny one-off glitches usually just get ignored. Has Claude changed that for anyone in a concrete way?**

Capitec, the South African bank, offers one case. According to Anthropic's customer story on Capitec, faults that the bank's engineering team would once have left alone now get investigated. The example given is very small in scale: a single message, out of a billion in one day, was delayed by three seconds. Claude Code, the coding agent that Capitec's engineers use, mapped the environment and found the cause of that delay. For background, Group CIO Andrew Baker said of the earlier period that seventy percent of the team's time went to audits, support, uptime and working out what had happened.